# Questions from an Amazon Bedrock team adopting Claude Fable 5.2

**Which model ID do we send?**
Amazon Bedrock is the one platform where the plain ID `claude-fable-5-2` isn't used. Bedrock callers send an inference profile ID, for example `global.anthropic.claude-fable-5-2`, and they send it to the `bedrock-runtime` endpoint. No other Bedrock endpoint serves the model. On all other platforms, the switch from Claude Fable 5.1 replaces `claude-fable-5-1` with `claude-fable-5-2`.

**Our agent controls a desktop through `computer_20251124`. Does that tool still work?**
On Amazon Bedrock it does. Both Claude Fable 5.2 and Claude Mythos 5.2 accept this earlier computer use tool there. With the InvokeModel API, the request body needs this value in its `anthropic_beta` array:

```json
{
  "anthropic_beta": ["computer-use-2025-11-24"]
}
```

**We also run the same agent on the Claude API. Can it share that tool definition?**
No. Anywhere other than Bedrock, Claude Fable 5.2 answers a `tools` entry of type `computer_20251124` with a 400 error. The Claude API deployment has to declare the `computer_toolset_20260801` toolset. That move has three parts: remove the computer use beta header, send the entry without a `name` and without display dimensions, and revise the agent loop so that it handles the toolset.

**Is the newer model more expensive?**
It is cheaper per token. Claude Fable 5.2 is priced at $8 USD per million input tokens and $40 USD per million output tokens. The matching Claude Fable 5.1 figures are $10 USD and $50 USD.